An identity administrator at a university already has an Entra desktop client app that lets Claude Desktop reach Microsoft 365 through the remote connector service. Now that the team wants devices to call Microsoft directly, he plans to save time by adding mail and file permissions to that same registration.

He should not do that. The local Microsoft 365 connector in Claude Desktop on 3P needs a separate Microsoft Entra public client app dedicated to local mode. The remote connector's app is consented only for the connector's own scope, so its tokens reach nothing but the connector service. Local mode requires Microsoft Graph permissions directly. If those were added to the remote app's client ID, any token issued for that client ID could read Microsoft 365 data directly, across the whole tenant. He registers a new app and leaves the existing one unchanged.